A wedding-photography studio has an agent that sorts galleries on its own machine, mostly after weekends. A process that checks for jobs all week seems wasteful to the studio's developer.

Claude Managed Agents, in beta on the Claude API and Claude Platform on AWS with the header `managed-agents-2026-04-01`, supports webhook-triggered self-hosted workers for this case. They avoid an idle poller, but Anthropic must be able to reach an endpoint that the studio exposes. Setup has three steps:

1. In the Claude Console, define a webhook endpoint that listens for `session.status_run_started`.
2. On the handler host, export the webhook signing key, along with the environment ID and environment key.
3. Write a handler that starts the worker when that event arrives.

The Python, TypeScript and Go SDK workers support this trigger. The `ant` CLI worker does not.